The "Model Context Protocol" (MCP) module of the Claude Academy course "Claude on Google Cloud", a course on Claude through Vertex AI, begins with Introducing MCP. It continues with MCP clients, Project setup, Defining tools with MCP, The server inspector, Implementing a client, Defining resources, Accessing resources, Defining prompts, Prompts in the client, and MCP review. The "Quiz on Model Context Protocol" concludes it.